# Decision Guide: Which agent-sdk-workshop Recipe Fits Your Goal?

You have finished Anthropic's Agent SDK workshop ahead of time, or you want to continue after it ends. The `extend/` directory of the `anthropics/agent-sdk-workshop` repository exists for that situation, and it collects recipes for adding your own components to the repo. Choose one by asking what you want to change.

**Do you want another tool?** New tools go into the repository's shared library. Follow `extend/add-a-tool.md`.

**Do you want another sub-agent?** Sub-agents are also added to the shared library, through a separate recipe, `extend/add-a-subagent.md`.

**Is mock data no longer enough?** When you want a real API call in place of mock JSON, `extend/connect-a-real-api.md` covers the swap.

**Does the answer need to be read by a program?** To get machine-readable JSON output instead of prose, start with `extend/structured-output.md`.

**Are you still looking for a project?** Suggestions for what to build are in `extend/ideas.md`.

Two of these recipes both mention JSON and are easy to confuse, so the table separates them:

| Goal | What changes | Recipe |
|---|---|---|
| Use a real API | Mock JSON is replaced by a real API call | `extend/connect-a-real-api.md` |
| Get parseable results | Prose output is replaced by JSON | `extend/structured-output.md` |

The first removes mock JSON from the data side, while the second produces JSON on the output side.